Mei is writing a mobile admin screen that displays the Claude settings in effect for a Slack channel, inherited values included. She needs to know which fields may still come back empty so that she adds the right checks.

In the beta Claude Tag API, a `BetaClaudeTagSettings` object read with `include_inherited` follows three rules:

- `enabled` and `guest_policy` are never null.
- `instructions`, `model` and `environment_id` are null when no settings level sets them.
- `reply_mode` is null unless the channel itself stores one.

The last rule matches the fact that a channel alone stores a reply mode, which describes how Claude takes part in that channel. Mei can render `enabled` and `guest_policy` directly, and she needs null handling for the other four fields.